**Before and after: what enabling Access Transparency changes**

Turning on Access Transparency for an eligible Claude Platform organization adds a record and leaves Anthropic's access rules as they were. The record consists of `anthropic_access` events in the Compliance API Activity Feed, one for each view of covered content (eligible prompts and responses) by Anthropic personnel.

| Question | Without the feature | With the feature |
| --- | --- | --- |
| What sets the purposes for which Anthropic personnel may access content? | Your agreement with Anthropic and the Usage Policies | The same agreement and policies |
| Do automated safety systems and classifiers process content? | Yes | Yes |
| Does a human view of covered content reach your feed as `anthropic_access`? | No | Yes |
| Does a classifier run produce `anthropic_access`? | No | No |

The first row means the feature is neither a permission nor a barrier. It grants Anthropic no new access and removes none.

The second and fourth rows govern how to read the feed. When a classifier examines a request, no `anthropic_access` event follows unless a human reviewer later views that content. An empty feed therefore supports one statement, that no human at Anthropic viewed the covered content, and says nothing to suggest that automated systems passed it over. Automation can initiate just one event type, the `cmek_preserve` preservation record.

The boundary between "before" and "after" depends on when content was written. Coverage applies to content written to the Claude API on or after the enrollment date, and it might take up to 2 hours after enablement to begin. Views of earlier content might be reported too, without any guarantee.